**Q: Manual vs. Plan in Claude Code: what's the difference?**

Both are permission modes, the setting that decides what Claude can do without asking you, but they insert your review at different points. In Manual mode, Claude asks you before it edits files and before it runs shell commands. In Plan mode, Claude first explores and then proposes a plan, and it does so before starting the work.

Choose Manual when you want to be asked about edits and commands as they come up. Choose Plan when you want to see the proposed approach before Claude begins. Claude Code also offers two other modes, Auto and Accept edits.